A search indexer at an engineering firm pulls Claude records with a hard-coded pause between calls. The pause is too slow at night and too fast at noon, when other jobs share the quota.

The Claude Compliance API reports the shared budget of 600 requests per minute per parent organization once the API key authenticates, so a client can throttle before a 429 arrives. Three headers carry it:

- `anthropic-ratelimit-requests-limit` is the per-minute request budget.
- `anthropic-ratelimit-requests-remaining` is the budget left in the current window.
- `anthropic-ratelimit-requests-reset` is the RFC 3339 timestamp when the window resets and the full budget is restored.

The indexer can slow down as the remaining count falls and resume after the reset time. Two exceptions matter: responses from the Security posture endpoint, and from the remote session list with `order_by=updated_at`, can report their own limit instead.